**Q: My cofounder and I are moving from my personal Ultra subscription to a Team plan. I assume the API credits just keep flowing into the same Console org, since I already linked it?**

That assumption is wrong. The link between your plan and the Claude Console organization ends when you move from Max or Ultra to Team, so the team's monthly API credits need a fresh claim.

Two conditions apply. The Team plan must have been active for seven days, and the person claiming must be a Team Owner or Primary Owner. That person also needs the Owner, Admin, or Billing role in the Console organization. Once the seven days have passed, they open **Organization settings > Billing** on claude.ai, find the **API credits** section, and select "Link organization."